Telling Claude at the start how you want it to engage with you, for example asking it to push back on wrong assumptions, can change how the rest of the conversation goes. Few people did so in the sampled Claude.ai chats from January 2026: the behavior appeared in just 30% of them. That figure, and the recommendation to state such expectations early, came from Anthropic's February 2026 AI Fluency Index report.